Quickstarts and the Claude Cookbook are both Claude Platform learning resources, and what separates them is the thing each one delivers. Quickstarts, hosted at https://github.com/anthropics/claude-quickstarts, are deployable applications built with the Claude API. The Claude Cookbook, hosted at https://platform.claude.com/cookbook, holds replicable code samples and implementations. They also live on different sites: Quickstarts on GitHub, the Cookbook on platform.claude.com.